The tech lead of a small game studio has let AI agents write much of the team's code, and now he is the one holding everything up. He cannot read every line at the pace it arrives, and he wants a working process to borrow.

The Claude Code team shares its own process in the article "How the Claude Code team does code review." It takes up his exact question: "How do you review code at the volume agents produce it?" The process runs from Claude verifying its own work to risk-tiered human approval, meaning that human sign-off is organized by the level of risk a change carries. People remain part of the review, alongside Claude's checks on its own output. The article also includes a checklist for adopting the process, which gives the tech lead a concrete starting point for his studio.